**Building a PDF viewer that jumps to whatever Claude cited. Which pages should it open, given the two numbers I get back?**

Open `start_page_number`, and treat `end_page_number` as the first page outside the range. The Claude API cites PDFs with a `page_location` citation, where page numbers are 1-indexed and the end is exclusive. A passage on page 5 is reported like this:

```json
{
  "type": "page_location",
  "cited_text": "Water is essential for life.",
  "document_index": 1,
  "document_title": "PDF Document",
  "start_page_number": 5,
  "end_page_number": 6
}
```

Only page 5 is cited here, and page 6 is not part of the range. To get the last cited page for display, subtract 1 from `end_page_number`.